**Worked example: vetting one round's row before sharing it**

A developer is hill-climbing with the claude-api skill (`/claude-api hillclimb`), which means changing a Claude-powered app and re-scoring it on a fixed eval each round. Round 2 has ended and its runner has exited. The full viewer, `build-report.mjs`, is not on disk, so the lite builder, `build-report-lite.mjs`, produces the report. The result is a summary table followed by one row per case, each showing the primary metric by round and linking to its trace file. The build also leaves `trajectory/scores.tsv`, a file that the full viewer would have written too.

Before sharing anything, the developer re-runs the spot-checks first done ahead of the loop, now against round 2's row in the status table. With the full viewer, the Summary tab would get the same inspection. Three questions apply to every metric and performance column: is it present, is the value plausible, and does it agree with what changed?

Round 2's change was `effort=medium`. In the workflow's sample status table, that change looks like this against the baseline:

| round | change | s/turn | out toks | $/run |
|---|---|---|---|---|
| 0 | baseline | 19.8 | 480 | $2.60 |
| 2 | effort=medium | 11.2 | 310 | $1.40 |

Those columns are filled and moved together. Imagine that the developer's row showed `$0.00` for cost and `0.0s` for latency. Such values signal a runner bug, as would result rows lacking `usage` or `latency_s`, or a column that ignored the change's predicted effect. The developer would fix the runner and would not announce the row as a cost or latency win.